# How-to: three Claude for Government tasks, and whether each starts in the browser or the app

Claude for Government users move between a browser and a Claude app. Claude itself is used in an app such as Claude Desktop. The web portal, which holds your account pages, is a separate place that you open in a browser.

## Open the web portal (browser)

Type your agency's Claude for Government address, add `/gateway` after it, and sign in. Go back to your Claude app when you want to use Claude, because the portal is not the place for that.

## Reconnect after a session ends (app, then browser)

This task begins in Claude Desktop and passes through the browser. Select **Sign in again** in the app. A browser opens, and you complete the sign-in there. Claude Desktop reconnects afterward, and your chats stay on your computer.

## Produce a diagnostic report (app)

A diagnostic report is a file that your help desk may request when something isn't working. You make it in Claude Desktop, following this menu path:

**Help > Troubleshooting > Generate Diagnostic Report**

Windows and Linux users find **Help** in the application menu, marked ☰. Click **Export to file** to save the report. Check its contents before sharing the file or adding it to a ticket.

| Task | Starting point |
|---|---|
| View account pages | Browser, at the `/gateway` address |
| Sign in again | Claude Desktop, finished in the browser |
| Export a diagnostic report | Claude Desktop |